A help desk lead at a university keeps a spreadsheet that guesses which staff member ran which session in Claude Desktop on third-party (3P), matching timestamps against support tickets. A colleague suggests attaching user identities to the records, and the lead hesitates because she isn't sure where those identities would travel.

User attribution in the app's OpenTelemetry export answers both concerns. Claude Desktop on 3P attaches two attributes, `enduser.id` and `process.owner`, to the session activity that it exports to the organization's own collector. Those two attributes appear only on that export. The telemetry bound for Anthropic, meaning crash reports and product analytics, does not carry them. Once the export is set up to the university's collector, she can read those attributes from her own records and retire the spreadsheet.